A hobbyist who writes small games as Claude Code mods wants her mod to get another chance to draw whenever its animated region breaks.

Her animation is a `Client` element, a region drawn by a second file in the mod. When that file fails to load, draw, or run, the mod's hooks receive a `ui.fault` event. If the mod handles `ui.fault`, Claude Code then draws the render site again. A render site is a place a mod can draw, such as a pane, and Claude Code fires `ui.render` whenever it is about to draw one.

She should check versions first, because `ui.fault` requires Claude Code v2.1.289 or later. In the terminal, a failed `Client` is replaced by a dimmed line such as `my-mod: Client client/spinner.js: boom`, while the other elements of the drawing stay visible.